Switching from direct Messages API calls to an agent product on AWS could be expected to change which models have classifier refusals, the responses produced when a safety check declines a request. On Claude Platform on AWS the models stay the same: Claude Haiku 5.5, Claude Sonnet 5.5 and 5.6, Claude Opus 5, 5.5 and 5.6, and Claude Fable 5, 5.1 and 5.2. What changes is the status. Refusals on those nine models are available in the Messages API and in beta in Managed Agents.